**Every failure wakes the on-call engineer**

The security bot at a craft brewery's distribution arm pages a human whenever logging someone out of Claude returns anything but success. Its developer wants the bot to recover from passing failures alone.

Two statuses from `POST /v1/organizations/users/{user_id}/sign_out`, the beta Claude Enterprise Admin API endpoint for signing a member out everywhere, are temporary and call for a resend:

- **429:** The organization has exceeded the rate limit that Admin API endpoints have in common. Sign-out has no limit of its own. The bot reads the `retry-after` header to learn when to try again.
- **503:** A service the request depends on is temporarily unavailable. Nothing rolls back, so whatever was ended remains ended, and sending the request again ends the remainder.

Each resend needs the same `write:members` key and the header `anthropic-beta: admin-user-sign-out-2026-10-08`.